An IT director at a retail chain hears that a cost-code labeling feature is already active for her organization. She didn't approve a rollout and goes hunting for a switch to disable it before employees get confused.

The feature is project tags, in beta on Claude Enterprise plans, and it's on automatically for eligible organizations. It has no effect until an Owner creates a tag, so if nobody with Owner access has made one, nothing has changed for users. Creating tags is limited to the Primary Owner, Owners, and custom roles with Owner access. If she still wants project tags turned off, the way to do it is to contact her organization's account team.